Take an ordinary function, `get_weather(location: str) -> str`, whose docstring explains its argument under `Args:` and its result under `Returns:`, and whose body returns a `json.dumps(...)` string. The Anthropic Python SDK can build a tool schema from that signature and docstring, which makes the function usable as a tool. One decorator triggers this, and it is imported with `from anthropic import Anthropic, beta_tool`: `@beta_tool`.

```python
import json
from anthropic import Anthropic, beta_tool


@beta_tool
def get_weather(location: str) -> str:
    """Get the weather for a given location.

    Args:
        location: The city and state, for example, San Francisco, CA
    Returns:
        A JSON-encoded string with the location, temperature, and weather condition.
    """
    return json.dumps({"location": location, "temperature": "68°F", "condition": "Sunny"})
```